**Bluenote's vision for AI in life sciences**

Bluenote is a small North American company that uses Claude to build AI agents for life sciences organizations. The agents handle regulatory workflows, technical documentation, and manufacturing and supply chain operations. Anthropic's customer case study of Bluenote ends with a statement of where the company wants this work to go.

Fatima Sabar, CEO and Founder of Bluenote, described the goal in one sentence: "We envision Bluenote as a deeply embedded layer of intelligence that supports life sciences from discovery through development and delivery, and evolves alongside the science itself." Her statement covers three stages (discovery, development and delivery) and expects the product to change as the science changes.

Sabar tied that ambition to the company's relationship with Anthropic. Partnering with Anthropic, she said, means that Bluenote can bring the most advanced AI capabilities into life sciences operations while holding to the highest standards of accuracy, traceability, and quality. Traceability matters in this field because, as Bluenote CTO and Founder Katsuya Noguchi put it, tracing medical and technical content back to its underlying data at a granular level is critical for quality control and audits.

The case study's own argument concerns time. Regulatory submissions, clinical trial reports and quality validations can take days or weeks of a researcher's time, and the case study holds that every hour saved from administrative tasks is an hour that scientists can dedicate to innovation. It describes a vision of the future in which AI augments human expertise, so that medical breakthroughs happen faster and reach the patients who need them most.